# Worked example: cost estimates on the Usage page of Claude Desktop on 3P

An administrator runs Claude Desktop on 3P (third-party) through a gateway and wants users to see what their usage costs. The three keys involved have been available since version 1.37937.0.

**First pass: turn the estimate on.**

```json
{ "inferenceModelPricingEnabled": true }
```

This boolean, "Show estimated cost" in the app, adds an estimate in USD to the Usage page. With nothing else set, it uses Anthropic list price.

**Second pass: apply a discount.** Suppose the company pays 85% of the price.

```json
{
  "inferenceModelPricingEnabled": true,
  "inferenceModelPricingMultiplier": 0.85
}
```

The "Price multiplier" is a number from 0 to 1 that scales every estimated cost, so an estimate of $20 becomes $17.

**Third pass: price the gateway alias.** The gateway also serves an opaque alias, `team-large`, that cannot be matched to a Claude model. IDs like this are left out of the estimate until `inferenceModelPricing` ("Model pricing") supplies a rate. The figures below are invented for illustration and are not list prices.

```json
{
  "inferenceModelPricing": [
    {
      "name": "team-large",
      "inputPerMtok": 4,
      "outputPerMtok": 20,
      "cacheReadPerMtok": 0.5,
      "cacheWritePerMtok": 5
    }
  ]
}
```

All five fields are required. The four rates are USD per million tokens, and they replace Anthropic list price for that model. The single `cacheWritePerMtok` value serves 5-minute and 1-hour prompt-cache writes alike. For `name`, use an ID from the model list or another ID or alias that the provider serves. A built-in Claude ID also covers its dated and provider forms.

Both adjusting keys depend on the first one. While `inferenceModelPricingEnabled` is off, the multiplier and the per-model rates are ignored.